**If the lesson-plan skill for K-12 teachers is set to produce Word files, does it also make a Claude Doc or artifact as a preview?**

No. The `k12-lesson-plan-creation` skill in the GitHub repository anthropics/k12-teacher-skills builds classroom-ready, standards-aligned lesson plans, and it has a delivery route called the Word path, specified in the skill's `rendering/docx.md`. On that path every document is delivered as an editable Word file. The skill makes no artifact and no Claude Doc there, so the Word documents are what the teacher receives.